`fallbacks` field errors form one of three troubleshooting categories for server-side fallback, the Claude API beta that retries a classifier-refused request on another model. The other two are requests that didn't fall back and responses from an unexpected model. Known causes of a 400 error on the field include a list outside the limit of 1–3 entries, an entry key other than `model`, `max_tokens`, `thinking`, `output_config` or `speed`, and a `server-side-fallback` beta other than `server-side-fallback-2026-07-01` or `server-side-fallback-2026-06-01`.